`ListenersManager` in the email-agent demo of Anthropic's claude-agent-sdk-demos repository brings in each TypeScript listener script (a file that handles email events) through a dynamic import. The file path gets a query string holding the current timestamp, and the whole load is wrapped in try/catch:

```typescript
try {
  const filePath = join(this.listenersDir, filename);
  const module = await import(`${filePath}?t=${Date.now()}`);
  // ...register the listener
} catch (error) {
  console.error(`Error loading listener ${filename}:`, error);
}
```

An error in one file is logged, and the remaining files continue to load.